Apache 2.0 is the license to record when a Swift project lists its dependency for using Claude through Apple's Foundation Models framework. The copyright holder is Anthropic PBC and the copyright year is 2026. Those details belong to the beta package in the anthropics/ClaudeForFoundationModels repository on GitHub, whose name is Claude for Foundation Models.